AWS sources, executable sources, and certificate sources all get refused when a Workload Identity Federation file is handed to Claude Code's self-hosted Agent Proxy. Only two token origins are accepted for federation: a file, or a URL whose IP address is loopback or link-local. Federation is one of three forms that the proxy's Google Cloud credential file may take. The others are a service account key and service account impersonation, where the impersonation has to start from either a key or federation.